**Rate limit of List Plugin Versions**

List Plugin Versions, in Anthropic's Plugins API for Claude Enterprise organizations, is limited to 300 requests per minute. The limit applies to the organization the key was created in, or to the parent organization if the key has no organization of its own. It is not reserved for this endpoint: all Plugins API `GET` requests and validation requests share the same 300 per minute.